A two-person team sells a recipe costing web app and wants it usable inside Claude. They already have a working login page and would rather not build a token handoff.

They have that choice for a website embedded in an MCP App, where the site loads in an `<iframe>` inside the app's view. One way to sign a user in passes a short-lived, single-use token from a server tool through the view to the site. If the site's sign-in pages can be framed, the site can show its sign-in form inside the frame instead, and no token passes through a tool.

The condition matters. If the pages restrict framing, their `frame-ancestors` directive must list `https://claude.ai` and the connector's exact sandbox host, the `claudemcpcontent.com` subdomain that serves the view.